An operations manager tells a new hire, Leon, to install a plugin with a line ending in `@claudeai-ops-kit`. Claude Code replies `Marketplace "claudeai-ops-kit" not found`, and Leon starts searching GitHub for a repository with that name.

He can stop searching. A marketplace is a catalog that Claude Code installs plugins from, and one whose name starts with `claudeai-` is hosted on claude.ai. Claude Code adds this kind by name, using the `--claudeai` flag, from the shell:

```shell
claude plugin marketplace add --claudeai claudeai-ops-kit
```

The general form is `claude plugin marketplace add --claudeai <name>`. Marketplaces with other names work differently: Claude Code has no index to look them up in, so they need a source such as a GitHub `owner/repo`, a git URL, or a path.